**Work from the old laptop got left behind twice**

Fatima, a curriculum designer, once moved to a new laptop by importing a Claude Desktop export with **Import as my own**. Later her school changed its third-party (3P) configuration, and the projects and scheduled tasks from that export didn't follow.

The automatic copy of earlier third-party sessions had run on her laptop on a version before 5.11492.0. If the automatic copy is still on, Claude Desktop 5.11492.0 or later brings the projects and scheduled tasks of an export imported with **Import as my own**. The tasks arrive turned off, so Fatima turns on the ones she wants.

Sessions that are still missing come through step 2 of the import wizard, which imports sessions already on the computer. The wizard requires her administrator to have set `enabled` to `true` under `claudeAiImport`, and its local option is off when `allowedOrganizationUuids` is set.